**Q: My understanding is that agents in regulated industries mostly launch with a human still checking the work. Correct?**

Yes. Anthropic's forward deployed engineering (FDE) team reports that most agents in regulated work launch with a person checking some or all of their output. That launch arrangement comes with an agreement with the business and risk teams on the evidence that lets them move to reviewing smaller samples. The FDE playbook for taking agents to production covers this in step 12 (Plan the rollout), where human review comes down gradually, in the same way that a phased rollout widens the agent's scope.